Parallel subagents were tested as a latency lever in the Claude Cookbook's latency optimization notebook, published in November 2026. A subagent on the Claude Messages API is a separate request with its own `messages` array. Opus 5.5 needed three facts from an insurance claim record before deciding the claim. Answering each question in turn in its own conversation took 9.5 seconds in total. Handing the three lookups to Haiku 5.5 subagents running side by side took 5.7 seconds, or ×0.60 as long. Every request ran at low effort, and both setups got 5/5 decisions right. Latency varies with service conditions, so these timings may not replicate.